Scalable Capital's plugin for Claude does more than display account data. Its listing in the Claude marketplace on claude.com says users can manage four things through it: watchlists, price alerts, portfolio groups and savings plans. The plugin's listed tools include names related to each of these, such as `add_watchlist_item`, `create_price_alert`, `create_portfolio_group` and `get_savings_plan_config`.